Elena, debugging a multi-session run, opens a Claude Code file to see who is working with whom and notices that one entry lacks an agent type. Nothing is broken.

The file is the team config for agent teams, Claude Code's experimental feature enabled with `CLAUDE_CODE_EXPERIMENTAL_AGENT_TEAMS=1`, stored at `~/.claude/teams/{team-name}/config.json`. Its `members` array lists each member's name and agent ID, and teammates can read the file to discover one another.

The lead, the main session that spawns teammates, always has the agent type `team-lead`. A teammate's entry shows whichever agent type the lead named when spawning it, either a built-in type or a subagent definition. When the lead named none, the field is omitted, which explains Elena's entry. Claude Code maintains this file as runtime state, so she shouldn't fill the gap by editing it.